When deciding which Claude API failures a client should send again, three situations qualify. If the API is temporarily overloaded, the response is 529 `overloaded_error`. If Anthropic's service has an issue, it is 500 `api_error`. If the caller sent too many requests, it is 429 `rate_limit_error`. The last code has one exception: a 429 triggered by a monthly spend cap is not retryable.